An app built around Claude as a proactive agent became available as a research preview, according to an entry in Anthropic's Claude changelog dated October 21, 2026. The entry carried the Beta label and described the app as new, with Claude surfacing what needs a user's attention and doing the tasks handed to it. The app's name is Claude Duet.